Adding a plain text note such as "Found 2 matches" next to a tool's search hits makes a Claude Messages API request fail with a validation error. The array that carries the hits must contain nothing but `search_result` blocks as soon as it contains one. Supporting text can instead go inside one result's own `content` array, where it also becomes citable. The array in question is the `content` of the `tool_result` block, which is sent in a `"role": "user"` message and tied to the assistant's `tool_use` block by setting `tool_use_id` to that block's `id`.